Cleanup is explicit when a TypeScript program runs its own driver with Claude's beta browser toolset: create it with `new MyBrowser(backend, { urlPolicy })` (your class, wrapper, and URL check), do the work in `try`, and put `await browser.close()` in `finally`. Inside `try`, pass `model: "claude-opus-5-6"`, `max_tokens: 1024`, `tools: [browser]`, `messages`, and `stream: true`, adding `runToolsEagerly: true` so calls can begin while the response is unfinished. Those options go to `client.beta.messages.toolRunner`, and the runner it returns is read like this:

```typescript
for await (const stream of runner) {
  console.log(await stream.finalMessage());
}
```